**Q: I assumed the tools in the Claude Cookbook's MongoDB fraud review agent just return whole documents to Claude. Is that right?**

They don't. The Python handlers that run on the host for this Claude Managed Agents example trim results before sending them. The `get_transaction` handler returns the record minus two fields, `embedding` and `_id`. The `hybrid_search_similar_frauds` handler, which finds similar past cases, is stricter and keeps an allow-list of fields for each precedent:

```python
keep = ("transaction_id", "text", "amount", "sender", "recipient", "decision", "score")
```

Any of those fields present on a candidate are kept and the rest are dropped. One handler removes named fields, while the other selects named fields, and in both cases the stored vector never goes back to the agent.